The Thumbtack plugin for Claude accepts questions about home repairs, maintenance or improvements and matches the person asking with local pros, meaning home service professionals nearby. Thumbtack's marketplace listing describes the range of its coverage this way: "From leaky faucets to landscape design, we've got pros for every home project." The claim of covering every home project is Thumbtack's own.